The team behind a seasonal tax-help chatbot is shutting the product down. Their checklist has two lines: cancel the subscription and delete the Google Cloud project. They assume that either action disconnects Claude from the bucket they set up in their own account.

On Claude Models on Google Cloud (Anthropic managed), it doesn't. The bucket is customer-owned storage for Enterprise Frontier Safeguards (EFS, in beta), which holds a workspace's Sealed Safety Data, and neither canceling the subscription nor deleting the project takes a workspace off it.

The exit steps therefore come before both actions, in order, or data can be lost. First, take every workspace off the bucket. Next, send test requests with no sensitive data and list the bucket until no new objects arrive. Finally, stop pipelines from applying the Terraform setup file, wait for the Anthropic account team's confirmation, and remove only Anthropic's grants.